Claude in Microsoft Foundry can be run in two ways, which Anthropic calls "hosted on Azure" and "hosted on Anthropic". The first runs Claude in the customer's Azure environment. The second, hosted on Anthropic, was previously known as the Foundry Preview. Anthropic laid out both options when it announced that Claude was generally available in Foundry.